`tag_count` is one of the update types inside a `platform_workspace_updated` activity, returned by `GET /v1/compliance/activities` in Anthropic's Compliance API. For this type, `previous_value` and `current_value` each hold the number of tags on the workspace, written as a decimal string. Tag keys and tag values are never recorded. An entry for a workspace that went from two tags to three looks like this:

```json
{"type": "tag_count", "previous_value": "2", "current_value": "3"}
```